**Q: Which platforms for Zoom Video SDK? Need a headless bot, maybe mobile later.**

For the headless bot, use Linux. The custom video guide in the partner-built Zoom plugin for Claude, part of Anthropic's knowledge-work-plugins repository, lists five Zoom Video SDK platform options. Web is for browser-based custom video. Linux is for headless bots and for capturing or injecting raw media. iOS covers custom video on iPhone and iPad, Android covers custom video on Android devices, and Desktop covers custom desktop video apps.

Only two of those rows link to a further guide: Web points to `video-sdk/SKILL.md` and Linux points to `video-sdk/linux/linux.md`. The iOS, Android and Desktop entries are listed without a linked guide, so for the mobile work that table gives you the use case but no walkthrough.